Polling for work and being woken by a webhook both come up when a customer hosts the sandbox in Claude Managed Agents. Polling appears as `environments.work.poller`, which has `drain`, and on the command line as `ant beta:worker poll`. Running a worker appears as `EnvironmentWorker.run` (next to `handle_item`) and as `ant beta:worker run`. `beta_agent_toolset` is part of the same feature, self-hosted sandboxes.